**Q: How were compile errors handled in Bun's Rust port?**

Jarred Sumner used an orchestrator script that invoked the compiler once across the whole workspace. "Fixer agents" then ran through the error list in parallel with adversarial review, the build ran again, and the cycle repeated.

Anthropic's July 16, 2026 article on migrations with Claude Code notes that reviewing the error list helps catch systemic issues. Sumner ran into thousands of Rust module errors that surfaced after fixing cyclic imports, which Zig's lazy compilation had tolerated. He fixed the loop by encoding logic to classify whether to delete a dependency, move it, or restructure the boundary.